A pottery studio's kiln-scheduling app merges the overall feed with each helper agent's feed into one history. It drops repeats by remembering event IDs in a set, but answers to the helpers' requests still slip through in pairs.

With Claude Managed Agents (beta), one response to a subagent's tool call can appear on both the primary thread and the subagent's session thread, and the two copies can carry different `id` values. A set of IDs treats them as unrelated.

Build the key from `type` plus the call identifier. For `user.tool_confirmation`, that identifier is `tool_use_id` (`toolUseId` in Java, `toolUseID` in PHP, `ToolUseID` in C# and Go). For `user.custom_tool_result`, it is `custom_tool_use_id`. In Python, a confirmation's key is:

```python
key = (event.type, event.tool_use_id)
```

Both copies of the same confirmation produce the same key.